**I'm new to this. Does Zoom AI Services Scribe only handle one uploaded recording at a time, or can it also work through a backlog of calls we keep in S3?**

It covers both. The `scribe` skill in the partner-built Zoom plugin (in the `anthropics/knowledge-work-plugins` repository) lists these as two separate scenarios. One is on-demand clip transcription, which happens after a user uploads a single recording. The other is batch transcription of call archives stored in S3.

The skill's workflow says to choose fast mode for one short file and batch mode for stored archives or large sets. Fast mode is a synchronous call to `POST /aiservices/scribe/transcribe`, while an asynchronous batch job is submitted with `POST /aiservices/scribe/jobs`.